**Why a first screenshot can cost a messages cache hit**

A Claude API conversation that goes from containing no images to containing images, or the reverse, invalidates the cached `messages` portion of its prompt. Screenshots are images, so the rule reaches any agent whose history gains its first screenshot or drops all of them. This is one of the prompt caching considerations for the computer use tool: screenshot presence has an effect on the messages cache, and it is worth checking when cache hits on conversation history disappear in a computer use session.